When a lap-timing tool at a karting track fails, its error handler returns the whole incoming request, headers included, as the tool's output. A second developer has pasted a working bearer token into a tool's description as a usage example.

Both need to go before the server takes calls from a self-hosted Claude Managed Agents deployment. Agents there call the MCP server, the server that hosts the tools, with access tokens that the deployment obtains by trading workload authorization grants, which are JWTs that it signs. The MCP server's owner must keep tokens out of two places: tool results and tool descriptions.

For the track, the failure is still reported as a tool error once the tool has started, but its text describes what went wrong without the token. The description explains what the tool does and loses the pasted example.